To learn what share of Claude Code's proposals developers approve, divide accepted proposals by the total of accepted and rejected ones, working separately for each tool type (Edit, MultiEdit, Write, NotebookEdit). With 45 Edit proposals accepted and 5 turned down, 45 of 50 were approved, or 90 percent. The result is the tool acceptance rate, and the Claude Code Analytics API supplies the `accepted` and `rejected` counts for its formula:

```
accepted / (accepted + rejected)
```